**Is SEP-414 still the thing I should implement against for tracing in MCP?**

*I found SEP-414 while looking for how tracing works in the Model Context Protocol. It says "Final", so I assume it's the binding rulebook?*

Not quite. SEP-414, titled "Document OpenTelemetry Trace Context Propagation Conventions", is a Standards Track proposal for the Model Context Protocol (MCP). It was created on 2025-04-25 and reached Final status. Final means the text is kept as a historical record of the design as it was accepted, and protocol changes made after finalization do not appear in it. For authoritative requirements, go to the current MCP specification and its changelog. SEP-414 remains useful for understanding the accepted design and the reasoning behind it.